**Finance finally approved a yearly budget line for AI, which felt like a big win. Does that count as fully funded in Anthropic's transformation guide?**

It counts as the middle level. On the budget and resources dimension, the readiness matrix in Anthropic's Enterprise AI Transformation Guide scores an established annual AI budget at 3-4, which it calls "Growing capability." That is a step above project-based funding, which scores 1-2 ("Building foundation"). The top level, "Transformation ready" (5-6), is reserved for organizations that have secured a multi-year investment. The three levels run from funding by project, to funding by year, to funding across several years.